# Troubleshooting streamed output in the Claude Agent SDK

These entries apply to the Claude Agent SDK in Python and TypeScript. A stream event is a message that wraps a raw Claude API event as it arrives.

**No stream events arrive at all.**
Partial messages are probably off. Set `include_partial_messages=True` in `ClaudeAgentOptions` (Python) or `includePartialMessages: true` in `options` (TypeScript). The SDK then adds stream events to the `AssistantMessage` and `ResultMessage` objects you already get.

**A subagent's text never streams, and `parent_tool_use_id` is empty on every event.**
This is expected. The SDK emits stream events only for the main session and does not forward a subagent's token-level deltas. On stream events the field is always `None` (Python) or `null` (TypeScript). Attribute output to a subagent through complete messages instead, because those carry `parent_tool_use_id`.

**`user_message_uuid` is missing.**
In Python, `StreamEvent` does not expose this field, so it will never appear there. Elsewhere, don't expect it on every event. Claude Code sets it, subject to certain conditions, on the first non-ping stream event of a turn and again whenever the message that the turn is answering changes.

**One reply shows up as two `AssistantMessage` objects.**
Nothing is duplicated. Claude Code emits an `AssistantMessage` each time a non-empty content block completes, so text plus a tool call gives two messages, each containing just its own block. To recognize that they belong to the same response, compare the shared message ID: `message.message_id` in Python or `message.message.id` in TypeScript.